Historical meeting data and batch processing are served by polling in the partner-built Zoom plugin for Claude, and the thing polled is Zoom's Reports API. A single skill, `zoom-rest-api`, is enough for this job. The plugin's use-case guide on retrieving meeting details and subscribing to events lists the approach last among its five options, as Pattern 5, Reports API (polling).